After a refusal in a Claude Managed Agents session with async tools (beta, select models), the agent is halted, but the scripts it wrote to call tools are usually left open. The budget has the same effect, and many errors do as well. Don't assume, then, that a halted agent means its scripts have ended. The term for this halt of the agent is a "stop".